**One MCP server entry for a mixed fleet**

A game studio has artists on macOS, engine programmers on Windows and build engineers on Linux. Its local MCP server starts with a different command on each system, so the administrator has been maintaining three nearly identical configurations.

Claude Desktop v4.29.0 (2026-10-27) added `platformOverrides` to local, remote and web search entries of the managed `managedMcpServers` key. It gives an entry a different command, arguments, environment or helper on Windows, macOS or Linux. Any setting left out keeps the entry's own value, so she lists only what differs.

Two cautions apply. A mistake under any operating system drops the server on every device, so an error in the Linux part also removes it from the Macs. Releases before v4.29.0 use the entry's own settings on every device.